An events ticketing company reaches Claude through Claude Platform on AWS. Its cloud engineer is drafting a decommissioning plan for an Amazon S3 bucket that the Claude workspaces used to write to, and the draft ends with "delete bucket and roles once the status clears."

That line needs rewriting. The bucket is customer-owned storage for Enterprise Frontier Safeguards (EFS), which is in beta. After it is taken off every workspace, it shows as **Draining**, meaning no workspace uses it now but one did. Deleting the storage destination is what normally ends that status, but on Claude Platform on AWS a storage destination can't be deleted once a workspace has used it. The bucket stays **Draining**.

The plan should therefore keep the bucket and Anthropic's access to it. If the company wants to remove that access, the engineer talks to the Anthropic account team first and waits until the team says to proceed.